An engineering manager, Tomasz, worries that several agents porting files in parallel will settle the same ambiguity in different ways, or quietly rewrite the rules partway through. The Translation Rulebook for toml 0.10.2, kept at `examples/run1-toml/RULEBOOK.md` in anthropics/code-migration-kit-with-claude-code, opens with an answer to both worries.

Its meta-rule reads: "if two agents could answer a question differently, the answer goes in this file." Translating agents are told to read the whole document before writing any code. Inside loops the rulebook is read-only, so an agent that wants a rule changed queues an amendment and never applies it itself. Amendments are applied at gates by the human or the orchestrator, never in-loop. The rulebook's amendment log records two such rounds: A1 after the inventory and A2 after the stress test.